# How to Work with Past Meetings in Claude Using Read AI

Read AI is an AI meeting notetaker with a listing in the Claude marketplace. These steps lead from having an account to getting work done on meeting content.

1. **Have a Read AI account.** An account is required, and either a free plan or a paid plan works.

2. **Connect Read AI to Claude.** The marketplace listing has an "Add to Claude" link.

3. **Find the meeting.** With Read AI connected, you can search, retrieve and work with meetings held on Zoom, Microsoft Teams, Google Meet and video conference platforms. You do not need to copy and paste anything. Among the 15 tools that the listing names, six are meeting-related: `list_meetings`, `get_meeting_by_id`, `search_meeting_agent`, `create_meeting_agent`, `share_meeting_report` and `open_microphone_recorder`.

4. **Ask for the piece of work you need.** The listing suggests five tasks, all done inside Claude:
   - After a sales call, draft the follow-up emails.
   - Take the transcript of a customer interview and turn it into product requirements.
   - Recap a week of standups.
   - Prepare for the next meeting with context from the last one.
   - Update a CRM (customer relationship management system) with call notes.

As an illustration, a product manager on a free Read AI plan could retrieve a customer interview held on Google Meet and ask Claude to turn its transcript into product requirements.